Four machines run the Docker Compose install that lets Claude query a brewery's batch records, and all four carry the wrong identifier. The operator's plan is to request new tokens and drop them onto every machine in one pass.

The procedure for correcting a Claude Enterprise MCP tunnel's ID handles this differently. A new connect token, one of the tunnel's credentials, is needed only where the install's connect token isn't on the correct tunnel's page. Where it is already there, storing one is skipped. Where it isn't, an Owner provides one from that page in claude.ai.

Timing also differs by host. An added host, meaning one other than the first, doesn't store its new connect token during the credentials stage. It waits for a later step in deploying the correct value, which sends it back to the token-storing instructions.